Tomás maintains a Windows app for remote design reviews, built on the Zoom Video SDK. Participants' cameras already display correctly. Now the designers want to see each other's shared screens, and his plan is to copy the camera code and point it at the share.

The `video-sdk/windows` skill in the Zoom plugin warns against assuming that the two match. In the Zoom Video SDK for Windows, subscribing to a remote screen share works differently from subscribing to video, and the skill flags its screen share guide with the words "DIFFERENT from video!"

For viewing shares, the skill gives a reading order. First comes Screen Share Subscription (`examples/screen-share-subscription.md`), which covers viewing remote screen shares. Second is the SDK Architecture Pattern (`concepts/sdk-architecture-pattern.md`) for the event-driven pattern. Third is Video Rendering (`examples/video-rendering.md`), which lets Tomás compare share subscription with the video subscription he has already written.